# Scoping an EFS rollout: three questions that decide what to build

Before estimating the work to onboard customers to Enterprise Frontier Safeguards (EFS) on Claude Platform, a project lead can settle three questions.

### Did Anthropic say that customers apply directly?

If so, drop the eligibility list and the matching script from the plan. The platform follows the flow for customers who apply to Anthropic, which replaces the three standard steps: checking eligibility, creating and marking the user profile, and waiting for approval. If not, plan for all three.

### Script or in-house matching?

In the standard flow, the platform compares its customers with Anthropic's eligibility list. The Anthropic account team supplies a matching script with instructions. A team can run that script, or implement the rules from its instructions in its own tools. Both choices run on the platform's systems, and in both the check sends Anthropic no customer list and no customer names.

Whichever tool is chosen, it sits last in a fixed sequence:

1. Confirm that the customer has a direct agreement with the platform. Anyone else is handled as a customer without EFS.
2. Apply the platform's criteria that Anthropic approved in writing, if there are any.
3. Match against the list.

A matcher that runs over every account without the first two filters has the order wrong.

### Will any customer hold their own key and bucket?

For those customers the plan needs one more task. It comes after the wait for Anthropic's approval: setting up that customer's bucket and key.